**Q: The business I'm looking at pays above-market rent to a related party, and some personal spending seems to go through the books. What does datapack-builder say to do with that?**

Both items fall under related party adjustments in the datapack-builder skill, part of Anthropic's investment-banking plugin. Above-market related party expenses, with rent and management fees given as examples, are normalized to market rates. That change needs supporting documentation and a documented market rate comparison. Personal expenses run through the business are removed. Related party adjustments are one of the six common EBITDA adjustments that the skill describes.